**Q: Where do the instructions for each step of the clinical-trial-protocol-skill live?**

In the skill's `references/` directory. Anthropic's clinical-trial-protocol-skill is modular, and each step of its workflow is an independent subskill file:

```
references/
├── 00-initialize-intervention.md
├── 01-research-protocols.md
├── 02-protocol-foundation.md
├── 03-protocol-intervention.md
├── 04-protocol-operations.md
└── 05-generate-document.md
```

The `00` file collects device or drug information, and `01` handles clinical trials research and FDA guidance. Files `02`, `03` and `04` cover protocol sections 1-6 (foundation, design, population), 7-8 (intervention details) and 9-12 (assessments, statistics, operations). The last file, `05-generate-document.md`, handles NIH protocol generation. Claude is told to load each file only when its step executes.